A graduate student has one Claude Code session running simulations and fielding questions from her other sessions all afternoon. At some point its answers stop arriving, and its terminal shows a tool result that begins:

```text
Not delivered: this session keeps answering other sessions
```

This is a known limit of cross-session messaging, the Claude Code feature that lets Claude pass text from one session to another with its `SendMessage` tool: sending can pause after a long exchange. When a session's `SendMessage` result begins with that line, typing a prompt in that same session resumes sending. She switches to the simulation terminal, the one showing the result, and types something like:

```text
Send the latest results to the session writing up the analysis
```

Cross-session messaging requires v2.1.224 or later on macOS, Linux and WSL 2, and v2.1.234 or later on native Windows.